**Finding a record of administrative changes**

To find a record that the Primary Owner applied the unified HIPAA configuration, or of another administrative change in a Claude Enterprise organization, look in the audit logs. They are the wrong place to search for what happened inside a chat, Claude Code, or Cowork session, because the content of sessions isn't part of what they hold.